Liam wants Claude Code to use a separate configuration directory for his day job. Out of habit he wrote `"CLAUDE_CONFIG_DIR": "~/.claude-work"` in the `env` block of his user settings file, and the tilde was never turned into his home folder.

Expanding `~` or `$HOME` is a shell's job, and no shell touches these values. Claude Code copies each `env` entry into its environment exactly as typed. Any variable that holds a path therefore needs the full, absolute path. Liam corrects `~/.claude/settings.json` like this, with his own home directory in place of `/home/you`:

```json
{
  "env": {
    "CLAUDE_CONFIG_DIR": "/home/you/.claude-work"
  }
}
```

He keeps the entry out of the project's files, because project and local settings can't set `CLAUDE_CONFIG_DIR`.